Before creating a session in the Claude Managed Agents beta, a developer can ask three questions. Does spending need a ceiling? Should the agent continue working and answering messages during its tool calls? Do its MCP tools need OAuth credentials from a vault? Each yes maps to a field of the create request: `budget`, `async_tools`, and `vault_ids`, in that order. The spending question cannot be postponed, because a session that begins with no budget can't have one added afterward.